**Attribution for work Claude Tag picks up on its own**

*Sometimes Claude does something in a Slack thread without anyone directly asking. Whose name is that spend under?*

Claude Tag assigns it to a person in the thread where the work happened, in this order. First comes the member whose message Claude acted on, if there is one. Failing that, the spend goes to whoever mentioned Claude into the thread. If no one did, it goes to the person who started the thread. One case has no person to pick: work Claude started on its own in a thread started by Claude, another app or a bot is `proactive` spend and falls in the null `claude_tag_user_id` row. These rules apply to per-user rows from the Analytics API's beta cost endpoint on Claude Enterprise.